**Worked example: a Pro subscriber reaches the session limit in PyCharm**

Mara has an individual Claude Pro plan and runs Claude Code inside PyCharm. Her plan covers this, because Pro, Max, and Ultra include Claude Code in supported IDEs such as VS Code, Cursor and other VS Code forks, and JetBrains IDEs like IntelliJ and PyCharm. She logged in with the same Claude credentials she uses in the terminal, and her IDE work counts toward the limits shared across Claude and Claude Code.

Partway through a refactoring response, she reaches the five-hour session limit. Claude Code shows "Usage limit reached · wrapping up" and finishes the step it was on. This is the wrap-up allowance, a small, capped amount of extra work that counts toward her weekly limit. It is rolling out gradually, and her account happens to have it. Her follow-up request isn't covered, since the allowance applies only to a response already in progress.

Two days later, in the same weekly usage period, she hits the session limit mid-response again and gets no wrap-up, because Pro grants it up to once per weekly usage period. On Max it could apply at every five-hour limit, within the weekly limit. A verified Ultra account has no five-hour limit and so no allowance, while an Ultra account under a temporary limit is treated like Max until that limit is removed.

Mara can now enable usage credits, switch to a Claude Console account and buy API usage credits, wait for the reset, or consider Max if this keeps happening on her large repository.